**Claude Mythos on cloud partners after CVP approval**

Claude Mythos models become available on cloud partners about five business days after an organization is approved for the Cyber Verification Program (CVP), Anthropic's program for verified security professionals. An organization that has a committed contract with Anthropic has two tasks. It completes a short form sent by its account team, and it then accepts the private offer in its cloud marketplace. Anthropic provisions Mythos once both are done.